**Who creates the key for the Plugins API?**

*I've been asked to build a pipeline that publishes plugins to our Claude Enterprise organization through the Plugins API. I don't have credentials yet. Who should I ask, and what should I ask for?*

Ask your organization's primary owner, who creates the scoped Admin API key. The Plugins API requires an Enterprise Admin API key, and its scopes determine what it can call. `GET` endpoints accept `read:plugins`, while `POST` and `DELETE` endpoints accept `write:plugins`. Some endpoints accept other scopes too. A publishing pipeline uploads plugins and versions with `POST` requests, so `write:plugins` fits that work. The API is unavailable to Claude Platform (Claude Console) organizations and to organizations with HIPAA readiness enabled.